Customers of a bicycle repair shop describe strange noises in a web form, and the PHP developer wants a suggested diagnosis shown to the mechanic. The shop's hosting is on AWS, and the plan so far was to assemble the HTTP request by hand.

Anthropic's PHP SDK has a class for Claude in Amazon Bedrock's `bedrock-mantle` endpoint: `MantleClient`. Install it with `composer require anthropic-ai/sdk aws/aws-sdk-php`, name the region in `awsRegion`, and call `messages->create`.

```php
use Anthropic\Bedrock\MantleClient;

$client = new MantleClient(awsRegion: 'us-east-1');

$message = $client->messages->create(
    model: 'anthropic.claude-opus-5-5',
    maxTokens: 1024,
    messages: [
        ['role' => 'user', 'content' => 'What could cause a click on every pedal stroke?'],
    ],
);

echo array_find($message->content, fn ($block) => $block->type === 'text')->text;
```

`$message->content` holds a list of blocks, so `array_find` picks out the first one whose `type` is `'text'`. Access to Claude Opus 5.5 isn't marked Open; its criteria are on the Amazon Bedrock model access page in the AWS console.